**Q: I assumed the report command in the claude-code-monitoring-guide repo reads my Claude Code metrics from a separate JSON file. Is that how it works?**

No, the metrics sit inside the prompt. The report generation command in anthropics/claude-code-monitoring-guide runs `claude -p` with a single double-quoted shell string. That prompt tells Claude to use the Linear MCP to analyze the team's velocity for the last sprint and to combine it with Claude Code metrics written inline as JSON. The JSON's own double quotes are escaped as `\"` within the string. A shortened version, with most sample fields and the report instructions cut, looks like this:

```bash
claude -p "Using the Linear MCP, analyze our team's velocity for the last sprint and combine with these Claude Code metrics:

{
  \"claude_code_sessions\": 42,
  \"total_cost\": 103.45
}"
```